A Team plan administrator at an architecture firm gets two conflicting reports in late December. A partner with a premium seat says Fable seems to stretch further than usual. An intern with a standard seat says Fable is drawing down usage credits exactly as before.

Both are right. During Claude's Holiday 2026 usage promotion (December 21, 2026 at 11am PT to January 3, 2027 at 4pm PT), Fable use counts half on Max, on Ultra, and on premium seats in Team and seat-based Enterprise plans. On Pro and on standard seats, Fable still runs on usage credits, and the offer doesn't cover usage credits. The administrator can tell the intern that the seat type decides the outcome, and that a Pro subscriber would see the same thing.